**Can my app tell whether someone got into Claude through an email link versus Google or SSO?**

Yes, at the category level, through the `amr` claim in the ID token from signing in with Claude (beta). It's an array containing exactly one value. `otp` covers the emailed routes: a sign-in link, a sign-in code, or an organization invite link. `fed` covers Google, Apple, Microsoft and single sign-on.

Because those four share `fed`, the claim separates email links from external providers but doesn't say which provider was used. For any other case, `amr` is left out, and ID tokens returned by a refresh don't carry it either. Read it from the sign-in's token and handle its absence.